After an agent finishes its piece of a workflow run in Claude Managed Agents (beta), its result does not go to the agent that the session runs. Something else receives it, picks the agents that come next, and composes their prompts. That recipient is the workflow program, the code that the session's agent wrote to run many agents and combine their results, and it takes the next step by itself.